**Q: We namespace custom tools with prefixes, and some old ones begin with `ant__`. Anything to clean up before adopting dynamic workflows in Claude Managed Agents?**

Yes, those names have to go, because `ant__` is a reserved prefix in Managed Agents (beta). It causes a 400 error in two places:

- An update to an agent that has a custom tool starting with `ant__` fails until you send `tools` without that name.
- A new session is refused if its agent has such a tool, or if any agent listed in `subagents.predefined_agents` or `workflows.predefined_agents` does.

Rename or remove the tool in the same update that turns dynamic workflows on, and check the agents you list as well as the lead. Dynamic workflows use the `multiagent_20261001` type, which Amazon Bedrock doesn't support.